**Q: We have a pile of articles in Agility CMS that need to go into another language. I heard the Claude plugin can translate existing items as well as draft new ones. True?**

True. Translation is one of four things that the `edit-content` skill in the Agility CMS plugin does with content items: it finds, creates, updates or translates them.

Articles are among the item types it handles, along with blog posts, products, authors and any list content. The skill is used when someone wants to draft new content or change existing content. Like the rest of the plugin, which is listed in the Claude marketplace, it relies on your own Agility account permissions.